`CallError` is what a failed call returns in the Anthropic Rust SDK, the beta library for the Claude API. Its `CallError::Api` variant matches errors that come from the API. The inner error has a `kind()` method, and a match guard comparing it with `ApiErrorKind::RateLimit` singles out rate limits while other failures fall through to a later arm.

```rust
match client.messages().create(params).await {
    Ok(message) => println!("{}", message.text()),
    Err(CallError::Api(error)) if error.kind() == ApiErrorKind::RateLimit => {
        eprintln!("Rate limited: {error}");
    }
    Err(error) => return Err(error.into()),
}
```